**`inline-tools-2026-09-15` with compaction**

`inline-tools-2026-09-15` is the beta header that lets tool changes from mid-conversation `role: "system"` messages persist after Claude API compaction (itself beta, `compact-2026-09-04`, on models like `claude-opus-5-5`). Sent on the compaction request, it makes the returned block record those changes in a `tool_changes` field. Return the block unmodified and include the same header on each request that contains it; the API applies the recorded changes every time. A block lacking `tool_changes` is accepted, but nothing is applied, so the changes have to be stated again.